An agent that cleans up spreadsheets saves each conversation in its own format, keeping only Claude's text and reformatting tool output for readability. It rebuilds the history from that store on every call, and prompt caching stops hitting although model, instructions and tools never change.

For this pattern, cache diagnostics on the Claude API returns the `cache_miss_reason` type `messages_changed`. Model, system and tools all match, but an earlier entry in `messages` was altered, reordered or removed rather than appended to. Typical causes are truncated or edited history, and assistant turns or `tool_result` blocks re-serialized differently on resend. The agent should treat history as append-only and echo assistant `content` and tool results back verbatim. In the Python SDK, the assistant turn is stored exactly as received:

```python
messages.append({"role": "assistant", "content": response.content})
```